Partial text in a Claude Managed Agents session arrives in the shape used by the content of the buffered `agent.message`: a block with `type: "text"` and a `text` string that is at least one character long. The beta Sessions API names this block `BetaManagedAgentsTextBlock` and places it in the `content` field of an object marked `"content_delta"`. That wrapping object is `BetaManagedAgentsDeltaContent`.

```json
{"type": "content_delta", "content": {"type": "text", "text": "Checking the files"}}
```